**Q: The Slack plugin's standup comes out as Done, Doing and Blockers, right? What does the exact layout look like?**

That's right. The `standup` command in the partner-built Slack plugin of anthropics/knowledge-work-plugins tells Claude to use a heading with your display name and today's date, followed by three bulleted sections, `*Done:*`, `*Doing:*` and `*Blockers:*`. The template is:

```
*Standup for <display name> — <today's date>*

*Done:*
- Item 1
- Item 2

*Doing:*
- Item 1

*Blockers:*
- None / Item 1
```

The display name comes from the command's first step, a call to `slack_read_user_profile`. The Blockers section can simply read "None".